`async_tools={"type": "enabled"}` is the argument that turns on async tools for a Claude Managed Agents session in the Python SDK. It goes into `client.beta.sessions.create`, next to the agent and environment IDs:

```python
session = client.beta.sessions.create(
    agent=AGENT_ID,
    environment_id=ENVIRONMENT_ID,
    async_tools={"type": "enabled"},
)
```

The resulting session's agent can keep working and answer messages while its tool calls run. The argument has to be supplied in this create call, since a later session update can't switch the feature on.